**Claude for Desktop made a log file for my MCP server and it's full of lines. It captures stderr, so does that mean all of those are errors?**

Not necessarily. Files named `mcp-server-SERVERNAME.log` contain whatever the named MCP server wrote to stderr, and stderr isn't reserved for failures here. A stdio server (one that exchanges JSON-RPC messages over standard input and output) must never write logs to stdout, because that corrupts the messages. Such servers may therefore send all their logging to stderr, ordinary informational lines included.

Judge each line by its content before assuming something broke. Claude for Desktop keeps these files in `~/Library/Logs/Claude` on macOS and `~/.config/Claude/logs/` on Linux.